**We're scaling our Claude token refresher from one instance to three. I plan to lock just around the HTTP call. Enough?**

The lock has to cover more. For Linked billing (Claude Platform OAuth, beta), refresh each customer's OAuth tokens from one service, one refresh at a time per customer. Replicas share a lock, and a replica holds it from the moment it reads that customer's stored tokens until the new ones are stored. With a lock around the call alone, a second replica could read the old refresh token and send it after it has been used. If that happens more than 30 seconds after first use, the connection ends and the customer must be linked again.